**Q: I assumed the redesigned Claude projects only handle code repositories. My material is mostly documents, so are they no use to me?**

That assumption is mistaken, because threads handle documents as well as repositories. Threads are the parts of a redesigned Claude project that do the work, and what a thread does depends on what it has been given. With repositories connected, it opens pull requests and runs your tests. With documents, it reads them and drafts. Claude also checks in and follows through on work. Anthropic released these redesigned projects in beta in Claude Code on September 17, 2026.